Suppose a Model Context Protocol (MCP) server offering weather and resource utilities has to describe itself to a client. Under specification version 2026-07-28, it lists versions in `supportedVersions`, declares tools and resources in `capabilities`, places its self-reported name and version under `io.modelcontextprotocol/serverInfo` in `_meta`, and may add `instructions`. The object below is the `result` such a server returns when it answers `server/discover`:

```json
{
  "resultType": "complete",
  "supportedVersions": ["2026-07-28"],
  "capabilities": {
    "tools": {},
    "resources": {}
  },
  "_meta": {
    "io.modelcontextprotocol/serverInfo": {
      "name": "ExampleServer",
      "version": "1.0.0"
    }
  },
  "instructions": "This server provides weather and resource utilities.",
  "ttlMs": 3600000,
  "cacheScope": "public"
}
```